Two lines is the longest a bullet may run on a pitch slide, and 6-7 bullets is the most that one content box may carry. A lone word wrapping onto its own line, known as an orphan word, is ruled out. An example given in parentheses belongs either on the same line or indented underneath. Together these limits form the Text Density Rules of the pitch-deck skill, part of the Pitch Agent plugin in Anthropic's financial-services GitHub repository.